**How much configuration does a vet clinic's booking helper need?**

Before writing any code, a contractor automating a veterinary clinic's old appointment program wants to know which settings the request needs so that Claude Opus 5.5 can see the screen and click. On the Claude API, this is the computer use tool, a toolset whose actions the contractor's own application runs. It is one entry in `tools`, and that entry takes four parameters.

Only `type` is mandatory, and its value is `computer_toolset_20260801`. The other three are optional: `configs` adjusts individual actions, `cache_control` sets a prompt caching breakpoint, and `allowed_callers` has a single legal value, `["direct"]`.

```json
{
  "type": "computer_toolset_20260801",
  "allowed_callers": ["direct"]
}
```

The tool isn't currently available in Claude Managed Agents. Claude Opus 4.7, Claude Opus 4.6, Claude Sonnet 4.6 and Claude Opus 4.5 can't use this entry, because they support only `computer_20251124`, which needs a beta header.